**Q: I've heard the nine parts of the scientific-problem-selection skill (Anthropic's Bio-Research plugin) have to be done strictly in order, 1 to 9. True?**

A: Not quite. A workflow order exists, but it isn't mandatory. The sequence is: Skill 1 generates the idea, Skill 2 evaluates feasibility, Skill 3 defines success metrics, Skill 4 determines flexibility, Skill 5 plans execution and evaluation, Skill 6 prepares for failure modes, Skill 7 provides pivot strategies, Skill 8 synthesizes everything into a coherent plan, and Skill 9 orchestrates the complete workflow. One of the skill's design principles is flexibility, however, and under it the nine skills work independently, sequentially or iteratively.